**Claude keeps posting on its own in our team's Slack channel. I'm new here and didn't set any of that up. How do I find out what's running and stop it?**

Ask Claude in that channel. Claude Tag, which is in beta for Team and Enterprise plans, can hold standing work, such as follow-ups it scheduled. To get the list for the channel you're in, post this message:

```
@Claude what triggers do you have set up here?
```

That question lets you see the standing work set up there and switch it off. It works in any channel where Claude Tag is active, so you can repeat it wherever you notice activity you didn't expect.